# Glossary: Terms in a `/claude-api hillclimb` Final Report

The `/claude-api hillclimb` workflow repeatedly runs a fixed eval on a Claude-powered app, reads the failures, changes the code and runs again. These terms appear in the report it produces when the loop ends.

**`[REQUIRED]`.** A tag on an applied change that repairs something broken. A request parameter that returns an error on the target model is the typical case.

**`[TUNE]`.** A tag on an applied change that was a judgment call. The score went up, but the person who owns the app could reasonably turn the change down. Every change still in the codebase carries one of the two tags, so the owner can take part of the diff and leave the rest.

**Generalization gap.** The distance between the score on the train split (the cases read while iterating) and the score on the test split (the held-out cases). The per-round table prints both columns next to each other so the gap can be followed over time. If they drift apart from round to round, the report says so in words. A train gain supports the result but is never the claim itself.

**Failure taxonomy.** A count of zero scores by cause: refusals, harness or serving errors, timeouts, and genuine capability misses. It is included whenever the zeros come from more than one cause, since a single failure rate conceals the mix.

**Second-model check.** One extra run of the winning version on each additional model that the artifact will serve, done before the winner is recommended. It is needed only when more than one model is involved. Results are given per model, because failures depend on the model and a win measured on one does not carry over by default.